**Q: I've worked as an investigator for years, and my habit is to attach the warrant and let it speak for itself. Will that do for a records request to Anthropic, or do they want the case explained too?**

Anthropic asks for more than the attachment. A law enforcement request for records should include a description of the legal inquiry and, as a separate item, the matter type of the legal inquiry. So write out what the inquiry concerns and state what type of matter it is, then attach the warrant or other relevant documentation as well.

You send all of this by email, provided you are a law enforcement agent authorized to gather evidence in connection with an official investigation. Anthropic PBC discloses account records solely in accordance with its Terms of Service and applicable law.